Mechanics at an independent garage chain ask a Claude API tool whether a warranty booklet covers a given repair. The prompt requests relevant passages first, but for repairs the booklet never mentions, the tool offers loosely related text and reasons from it.

The prompt lacks an exit for the empty case and a limit on the analysis. An example that audits a privacy policy for GDPR and CCPA compliance has both, in two steps that transfer to warranties:

```text
<booklet>
{{BOOKLET}}
</booklet>

1. Extract exact quotes relevant to this repair. If you can't find relevant quotes, state "No relevant quotes found."

2. Use the quotes to analyze coverage, referencing the quotes by number. Only base your analysis on the extracted quotes.
```

The fallback gives Claude something honest to return, and numbered references tie each conclusion to real text. Hallucinations drop but remain possible, so costly coverage calls need confirming.